**How do I give running sessions a chance to save memory files before my process exits?**

*We redeploy often, and our Python webhook handler for Claude Managed Agents self-hosted sandboxes may be mid-item when that happens.*

Track each running task in a set, then cancel the tasks and wait for them before the process exits. Anthropic's sample handler (beta) does it this way:

```python
inflight: set[asyncio.Task[None]] = set()

async def shutdown() -> None:
    for task in inflight:
        task.cancel()
    await asyncio.gather(*inflight, return_exceptions=True)
```

Cancelling and then awaiting lets an in-flight work item upload its changed memory files and remove its memory store directories. Register each new task with `inflight.add(task)` and `task.add_done_callback(inflight.discard)`, and await `shutdown()` from your host's shutdown hook.